**Decision guide: choosing a Zoom Marketplace API endpoint**

The Zoom plugin in Anthropic's knowledge-work-plugins repository catalogs the Zoom Marketplace API in `marketplace-apps.md`. This guide starts from the task and points to the matching operation in that catalog.

**If you need a deeplink,** there are two candidates. `POST /marketplace/apps/{appId}/deeplink` generates a Zoom App deeplink; it belongs to the App tag and has the operation ID `GenerateZoomAppDeeplink`. `POST /zoomapp/deeplink` generates an app deeplink under the operation ID `generateAppDeeplink`, and it is the sole operation in the Apps tag.

**If you need an app's logs,** pick by kind. Use `GET /marketplace/apps/{appId}/api_call_logs` (`Getapicalllogs`) for API call logs and `GET /marketplace/apps/{appId}/webhook_logs` (`getWebhookLogs`) for webhook logs.

**If you need entitlements,** call `GET /marketplace/users/{userId}/entitlements` for a user's entitlements, or `GET /marketplace/monetization/entitlements` for app user entitlements.

**If you are working with one user's apps,** `GET /marketplace/users/{userId}/apps` retrieves the app requests of that user. To turn the user's app subscription on or off, send a PATCH to `/marketplace/users/{userId}/apps/{appId}/subscription`.

**If you want to notify,** app notifications are sent through `POST /app/notifications`, whose operation ID is `Sendappnotifications`.

**If you want custom field data,** a user's custom field values are read with `GET /marketplace/app/custom_fields`, whose operation ID is `getCustomFieldValues`.